**`list-keys` doesn't show the key that our self-run workers use. We just restored a self-hosted Claude Managed Agents backup. Can I get it back?**

If you created that environment key after the backup was taken, the restored database has no record of it, so the fix is a replacement. Issue one with the `mint-key` subcommand of `cma-server-admin`, run from the old archive's top directory in the terminal where your client points at the server:

```bash
echo "$ANTHROPIC_API_KEY" | ./cma-server-admin mint-key \
  -base-url http://127.0.0.1:8400 -env env_01595EKxaaTTGwwY3kyXdtbs -key-file -
```

Swap in your own environment ID after `-env`; `ant beta:environments list` shows the IDs. Give the new key to the workers that you run yourself, since workers authenticate with environment keys.